# Design note: the boundary of a customer-managed key in the Claude Science desktop app

**Scope.** This note describes what customer-managed encryption keys (CMEK) cover in the Claude Science desktop app, the client-side research app whose standalone access ended on December 16, 2026 (January 8, 2027 for Enterprise). Claude Science is now in Claude. With CMEK, content that Anthropic stores is encrypted under the organization's own key. Using CMEK doesn't prevent an organization from turning on Claude Science.

**Inside the boundary.** The key covers the content Anthropic stores from the app, including:

- model-call logs, which are the retained requests that carry members' conversations with Claude
- skills that members publish
- session transcripts, for Enterprise organizations that have the Compliance API enabled

**Outside the boundary: the member's computer.** Conversation history, files, artifacts, and memory live in a local folder, and Anthropic doesn't host them. From that set, only the portion the app sends to Claude reaches Anthropic, and the key applies to it there. The local folder calls for the organization's full-disk encryption and device management policies.

**Outside the boundary: connected compute.** Members can send work to their own SSH hosts, Modal account, or scientific model endpoints. That traffic travels directly to the destination without passing through Anthropic, so neither the organization's key nor any Anthropic-managed key protects it. Review each provider's data handling. These connections can be switched off under **Organization settings** > **Claude Science**.

**Interface effect.** When Claude's safeguards pause a chat, the app shows a **Chat paused** card. In an organization with CMEK enabled, that card doesn't display the **Send feedback** link.